**Comparison: `bin/` and `scripts/` in a Claude Code plugin**

Both folders can hold shell scripts, yet Claude Code treats them differently.

The `bin/` folder is the mechanism for shipping a command-line tool. While the plugin is enabled, Claude Code places `bin/` on the `PATH` of the shell it runs commands in. The tool is then callable by name, either by Claude or from a skill's instructions, with no installation step for the user. An executable called `hello-plugin` with this content becomes a command Claude can run:

```bash
#!/bin/bash
echo "hello from my-plugin"
```

The name `scripts/`, by contrast, is only a convention. A hook, which runs something automatically at a point in Claude Code's lifecycle, reaches a script there by a path such as `${CLAUDE_PLUGIN_ROOT}/scripts/format.sh`. When a `PostToolUse` hook with the matcher `Write|Edit` calls it, the script below uses `jq` to extract `.tool_input.file_path` from the hook's input and formats that edited file with Prettier:

```bash
#!/bin/bash
f=$(jq -r '.tool_input.file_path') && npx prettier --write --ignore-unknown "$f"
```

When revising either script, remember the manifest at `.claude-plugin/plugin.json`:

```json
{
  "name": "my-plugin",
  "version": "1.0.0",
  "description": "Review, formatting, and database tools for this team"
}
```

With `version` set, users stay on that version until the author changes the value. If a new tool changes what the plugin offers, revise `description` too, because that is the text users see for the plugin in `/plugin`.